The **App Attest** capability in Xcode is added to an app target under **Signing & Capabilities**, and it is one of the requirements for an iOS or macOS app to use App Attest authentication with the Claude API. The developer doing the setup also needs the Apple Developer Team ID and must hold the admin role in the Claude Console organization.